"Beta header" is the Claude Platform term for a header that grants early access. It covers two kinds of things: experimental features and new model capabilities. In both cases the access comes before the functionality becomes part of the standard API. Claude Managed Agents offers an example, since its agent configurations are in beta on every model and require the beta header `managed-agents-2026-04-01`.